Seeing the same record in two consecutive polling runs is expected with the beta Safety Cases API in Anthropic's Compliance API. A Safety Case first read as open comes back once it closes or once a Safety Notice (one of Anthropic's messages) names it. The `updated_at[gte]` filter also lets through cases that are slightly older than the timestamp you sent, and Safety Notices can appear more than once in their own list. In every one of these situations, look up the stored copy by `id`.